**One setting copied across three services at a recipe company**

A meal-planning company runs three services on the Claude API, each on a different Claude model: one drafts weekly menus, one scales recipes, and one checks grocery lists. An engineer wants a single shared setting that controls Claude's reasoning everywhere, and plans to paste the same value into all three.

The feature involved is thinking, and the Claude API configures it through the `thinking` field. A shared value is a risky shortcut, because what a given `thinking` value does depends on the model receiving it. The engineer should look up, for each of the three models, how that model treats the chosen value. Two more things belong in the same review: the display defaults for thinking, and the limits that apply when thinking is in use. Anthropic's Thinking configuration reference covers all of these points.